# Recipe: a terminal assistant that streams across a model handover

**Makes:** a Python function that prints Claude's reply as it arrives, even when a refusal moves the request to a second model.

**Needs:** the Claude Python SDK and client-side fallback, beta middleware that retries a refused request on models that you list.

```python
from anthropic import Anthropic, BetaFallbackState, BetaRefusalFallbackMiddleware

client = Anthropic(
    middleware=[BetaRefusalFallbackMiddleware([{"model": "claude-opus-4-8"}])],
)

def ask(state, messages):
    with (
        state,
        client.beta.messages.stream(
            model="claude-opus-5-5",
            max_tokens=1024,
            messages=messages,
        ) as stream,
    ):
        for text in stream.text_stream:
            print(text, end="", flush=True)
        response = stream.get_final_message()
    print("\nServed by", response.model)
    return response

state = BetaFallbackState()
response = ask(state, [{"role": "user", "content": "How does bounds checking work?"}])
```

**Method.**

1. Create a `BetaFallbackState` when a conversation starts, and hand the same object to `ask` on every turn. It remembers which model took over, so later turns skip the one that declined.
2. Open the state and the stream in a single `with` statement.
3. Loop over `stream.text_stream` once. If a retry happens, the middleware adds the fallback model's events to the stream that is already open, so no second loop is required.
4. Call `stream.get_final_message()` for the complete response, and take the serving model from its `model` field. It may be `claude-opus-4-8` although the request named `claude-opus-5-5`, and `fallback` blocks mark any handover.

**Before serving.** Check the stop reason on the returned response. Certain refusals aren't retried inside a stream, so a finished stream can still be a refusal with the middleware in place.